A brand protection manager at a beverage company sees a new drink with a similar name, advertised with the claim that it tastes better than her company's product. She wants to know which legal questions to bring to counsel.

For trademark matters, the infringement-triage skill in the ip-legal plugin (Anthropic's claude-for-legal repository) has Claude walk the confusion test of the relevant circuit. The practice profile's record of where the company is registered and enforces decides which circuit or jurisdiction test applies by default.

Two further analyses are conditional. Dilution is added if the mark is famous, and false advertising is added if there is a comparative claim. The rival's "tastes better" ad is a comparative claim, so false advertising is in scope here. The output flags which factors favor each side and leaves any conclusion to the attorney.